At a print shop, an agent has Claude operate a desktop layout program, looking at pictures of the screen between clicks. To shrink requests, the developer sometimes strips out every picture and sends text alone, and cache hits on the history come and go.

With the computer use tool on the Claude API, screenshot presence affects the messages cache. Prompt caching reuses an unchanged prefix in the order `tools` → `system` → `messages`, and toggling images between present and absent invalidates the messages level. A session that alternates between requests with screenshots and requests without them loses the cached conversation at each switch.

The tools and system levels come earlier in the prefix, so the image toggle doesn't invalidate them. The developer can keep image presence consistent through a job and cache the computer use definition by putting `cache_control` on the toolset entry itself.